# Launch checklist for a Claude Enterprise spend dashboard

Work through these items before shipping a dashboard built on `GET /v1/organizations/analytics/cost`, part of the Usage and Cost Analytics API. The API is in beta, so direct HTTP requests send `anthropic-beta: analytics-usage-cost-2026-08-24` and `anthropic-version`. Claude Enterprise organizations authenticate with a key that has the `read:analytics` scope.

## Trend charts

- [ ] **Both time parameters are set.** A series needs `time_bucket_width` together with `order_by=time`.
- [ ] **Direction matches the axis.** The newest bucket arrives first by default. A left-to-right chart wants this:

```text
time_bucket_width=1d&order_by=time&order=asc&group_by[]=model
```

- [ ] **Order within a bucket is understood.** The largest rows come first, so position does not identify a model.
- [ ] **The width is valid.** The choices are `1m`, `1h` and `1d`.
- [ ] **Labels say UTC.** Buckets follow UTC, and each row's `starting_at` and `ending_at` hold its bucket's bounds.
- [ ] **Gaps are handled.** Periods with no usage or cost return no rows. A missing recent bucket might instead mean its data is still to come, so avoid presenting it as a confirmed zero.

## Breakdown selectors

- [ ] **Teams.** Offer `rbac_group_id` only if teams are available to the organization; otherwise the request errors.
- [ ] **Child organizations.** `organization_id` and the `organization_ids` filter, written `organization_ids[]` in curl, work only with a parent organization's key. Every other caller gets an error.
- [ ] **Projects.** Grouping or filtering by `claude_project_id` or project tags requires a Claude Enterprise organization with access to project tags, or the response is a `400`. Parent organization keys have their own rules.
- [ ] **Chat and session tags.** Including them is subject to the project tag rules.